An independent developer, Solveig, plans to publish her Claude Code plugin for strangers to install. She also wants to chain several slash commands into a sequence. Looking at Anthropic's guidance, she asks which topics its authors still regard as unfinished.

The status list in the README of the command-development skill, part of the plugin-dev toolkit, names four enhancements as remaining and in progress. Advanced workflows means multi-step command sequences. Testing strategies concerns how to test commands effectively. Documentation patterns covers best practices for documenting commands. Marketplace considerations addresses publishing and distribution.

Both of Solveig's interests, sequences and publishing, are on that in-progress list. The same README also names reference files on these four topics, with approximate word counts: `advanced-workflows.md`, `testing-strategies.md`, `documentation-patterns.md` and `marketplace-considerations.md`. Their topics are nevertheless listed as remaining, not completed.